**Least privilege for Claude Code and Agent SDK agents**

Least privilege means limiting an agent to the capabilities that its specific task requires. For a Claude Code or Agent SDK deployment that needs it, the principle applies to four kinds of resource:

- **Filesystem:** mount only the directories needed, and prefer read-only mounts.
- **Network:** use a proxy to restrict traffic to specific endpoints.
- **Credentials:** have a proxy inject them instead of exposing them to the agent directly.
- **System capabilities:** drop Linux capabilities in containers.